Suppose an engineer wants Claude to open files, execute shell commands, look things up on the web and run code securely, all without being prompted at every step. The engineer also wants to skip writing an agent loop, setting up a sandbox, and maintaining tool execution and a runtime. Anthropic supplies those parts as a fully managed environment for autonomous agents. The product that bundles this harness and infrastructure is Claude Managed Agents, available in beta.